In an event registration product, Claude is asked to check each completed signup form, and the developer's prompt has it write fresh checking code for every form. That generated code consumes tokens each time.

An Agent Skill on Claude Platform, a directory of instructions and files that Claude uses through bash, can carry the check as a ready-made script. The developer writes `validate_form.py` once, bundles it in the Skill and mentions it in `SKILL.md`, the Skill's main instruction file.

When Claude runs the script, its code never loads into the context window. Tokens are consumed only by the output, such as "Validation passed" or a specific error message. That makes a bundled script far more efficient than having Claude generate equivalent code during the task, and the script also provides a deterministic operation.